**Revealing a tunnel's token is a read, so I figured it's a GET request. Is that right, and how do I rotate the token?**

It is a POST. In the Anthropic Python SDK, the beta method `client.beta.tunnels.reveal_token(tunnel_id)` calls POST /v1/tunnels/{tunnel_id}/reveal_token. Rotation has its own method, `client.beta.tunnels.rotate_token(tunnel_id, **params)`, which calls POST /v1/tunnels/{tunnel_id}/rotate_token. The reveal call takes only the tunnel ID, while the rotate call also accepts parameters. Either way, the object you get back is a `BetaTunnelToken`.

```python
token = client.beta.tunnels.reveal_token(tunnel_id)
rotated = client.beta.tunnels.rotate_token(tunnel_id, **params)
```